**Running Claude Code on Bedrock, Vertex AI, Foundry or a gateway with AGENTS.md**

Teams that use Claude Code through Microsoft Foundry, Google Vertex AI, Amazon Bedrock or an LLM gateway, and people whose sessions run with telemetry turned off, were the audience for a change dated September 23, 2026. Starting with Claude Code 2.1.281, all of these setups are included in support for AGENTS.md files.